Porting a credential cleanup tool between languages means watching capitalization in the delete result. The Claude Tag API (beta, Claude Enterprise organizations only) reports the ID of the credential just deleted from a Claude Tag Bundle, which keeps secrets for the services Claude reaches from Slack. Go and C# code reads that ID from `BundleCredentialID`. In PHP the name starts in lowercase, `bundleCredentialID`, and in Java it also ends in a lowercase letter, `bundleCredentialId`. All three spellings correspond to the response field `bundle_credential_id`, which is also the name in Python.